An event planner spends the morning at her desk working through a conference schedule with Claude in her web browser. Then she has to leave for a venue walkthrough and wants to continue that conversation from her iPhone without retyping everything.

The Claude iOS app, which Anthropic launched on May 1, 2024, syncs chat history with web chats, so users can pick up where they left off across devices. She opens the app at the venue, finds the morning's conversation about the schedule and carries on. According to Anthropic, the app offers the same intuitive experience as mobile web, meaning Claude used in a phone's browser, so someone who has used Claude that way should find the app familiar.